3.5, 7.5 and 11.5 years are the US maintenance fee points that decide whether a patent remains in force; a US patent that has failed one of those fees is expired and does not bar a product. Expiration dates need their own lookup in USPTO PAIR, PatentCenter or a foreign equivalent, with term adjustments, term extensions and terminal disclaimers taken into account. Both points are stated in `fto-triage`, the freedom-to-operate triage skill of the ip-legal plugin in Anthropic's claude-for-legal repository.